On Monday morning, a game developer reopens Friday's huge Claude Code session and condenses it first thing. It costs far more than the same step did midweek. The difference is the prompt cache. To run `/compact`, Claude Code sends a separate request that repeats the conversation's system prompt, tools and history and ends with a summarization instruction. While the cache is warm, that request reads the prefix from the cache, so a mid-session `/compact` costs a fraction of what the context size suggests and spends most of its time generating the summary. After a break longer than the cache lifetime, the history is reprocessed as uncached input, which is why `/compact` costs the most when resuming an old session. Running `/compact` on Friday before leaving would have read from a warm cache.